**`authProvider` on `StreamableHTTPClientTransport`**

`authProvider` is the option through which the Model Context Protocol (MCP) TypeScript SDK receives a client credentials provider. It is passed to `StreamableHTTPClientTransport` together with the server URL. A `Client` then connects over that transport, makes calls such as `listTools()`, and the transport is closed at the end. The secret shown is a sample value.

```typescript
import {
  Client,
  ClientCredentialsProvider,
  StreamableHTTPClientTransport,
} from "@modelcontextprotocol/client";

const provider = new ClientCredentialsProvider({
  clientId: "my-service",
  clientSecret: "s3cr3t",
  expectedIssuer: "https://auth.example.com",
});

const transport = new StreamableHTTPClientTransport(
  new URL("https://mcp.example.com/mcp"),
  { authProvider: provider },
);
const client = new Client(
  { name: "my-service", version: "1.0.0" },
  { capabilities: {} },
);

await client.connect(transport);
const tools = await client.listTools();
await transport.close();
```